**My watchlist report marks a moved champion as "Possible" fit. I take it that's judged against who we sell to, and not only on how senior the person is?**

That's correct: both things count. The watchlist skill in the Common Room plugin (anthropics/knowledge-work-plugins) rates a moved champion's fit as Strong, Possible or Poor. One input is the company context, meaning what your company sells and who it sells to, which the skill calls its ICP. The other is the seniority of the champion's new title. The skill also tells Claude to name the fields that decided the rating, so a "Possible" should come with the specific data behind it and not stand as a bare label.